**Answering questions about past Claude activity with evidence**

Which members touched a given account? What did Claude write during a sensitive conversation, and how long will that conversation stay on file? An organization on Claude Enterprise can answer such questions only from records it was already keeping. Three components supply those records and govern their lifespan: the Compliance API for conversation content and audit log events, OpenTelemetry for how the surfaces run, and the retention setting for how long content lasts. In a Claude Enterprise rollout, the three together are called visibility.